Priya has converted each recipe in a cooking publisher's archive into a long list of numbers, and she keeps all of them in a spreadsheet. To answer a reader's question, she would have to compare one new list against every row with code of her own.

What fits here is a vector database: a specialized database optimized for storing, comparing and searching through long lists of numbers such as embeddings, the numerical form of a text. In the retrieval-augmented generation (RAG) pipeline from Claude Academy's "Building with the Claude API" course, step 3 stores the embeddings of the text chunks in one. Priya loads her recipe embeddings into it ahead of time. When a reader asks something, she sends the question's embedding to the database and asks for the most similar stored embeddings. The most relevant chunk then goes into the prompt for Claude along with the question.